Two questions need answers before OpenTelemetry spans can travel from the Claude API to your monitoring tool: which OTLP endpoint should receive them, and how should the API prove it is allowed to send there? You answer the second with credentials for that endpoint, such as an API key. Both answers are stored together in a *destination*, which your organization adds in order to receive spans.